Longer transcripts raise the bill, and so does a larger count of them, when Claude Managed Agents curates an agent's memory store. The relationship is roughly linear on both counts, which makes it an approximation and not an exact formula. An estimate therefore has to consider length as well as number: ten lengthy sessions can be expected to cost more than ten brief ones. This cost pattern belongs to dreams, a research preview feature on the Claude API.